**Minimal curl for one day of Claude Code usage data?**

This cURL request calls the Claude Code Analytics API, part of the Admin API on the Claude API, for September 8, 2025:

```bash
curl "https://api.anthropic.com/v1/organizations/usage_report/claude_code?\
starting_at=2025-09-08&\
limit=20" \
  -H "anthropic-version: 2026-10-21" \
  -H "x-api-key: $ANTHROPIC_ADMIN_KEY"
```

`starting_at` is required and names the single UTC day you want, written as YYYY-MM-DD. `limit` is optional and sets the records per page; it defaults to 20 and can go up to 1000. The `anthropic-version` header is `2026-10-21`, and `x-api-key` carries your Console Admin API key, read here from the `ANTHROPIC_ADMIN_KEY` environment variable. A key scoped to just one workspace won't work for this request.